`/privacy-legal:use-case-triage` belongs to the privacy-legal plugin in Anthropic's claude-for-legal repository. It takes a processing activity and sorts it into one of three outcomes: a privacy impact assessment (PIA), a mandatory GDPR data protection impact assessment (DPIA), or proceed. It also surfaces conflicts with the company's privacy policy. The plugin's cold-start-interview skill recommends it as the first task after setup, run on one real processing activity.

```
/privacy-legal:use-case-triage
```